**Making a Zoom RTMS bot give up quickly during development**

During development and testing, a Zoom Real-Time Media Streams (RTMS) bot can be set to stop early rather than keep retrying. The webhook wait shrinks from the default five minutes to 60000 ms, connection attempts drop to two with 2000 ms between them, and only one reconnect is tried, after a 1000 ms base delay. These values make up the "fail fast" profile in the RTMS bot example of the partner-built Zoom plugin for Claude.

```bash
# Development/testing (fail fast)
export RTMS_CONNECTION_MAX_ATTEMPTS=2
export RTMS_CONNECTION_RETRY_DELAY_MS=2000
export RTMS_RECONNECT_MAX_ATTEMPTS=1
export RTMS_RECONNECT_BASE_DELAY_MS=1000
export RTMS_WEBHOOK_WAIT_TIMEOUT_MS=60000
```